A ski resort freezes all software changes from December 2026 until the lifts close in April 2027. Its guest-messaging bot runs on Claude Sonnet 5.5, and the contractor who maintains it needs to know whether the model could vanish in mid-season.

The lifecycle dates answer that. Claude Sonnet 5.5 (`claude-sonnet-5-5`) was released on September 28, 2026, and its status is Active (legacy): it is still available, though it is no longer the current Sonnet model. Retirement will come not sooner than September 28, 2027, months after the freeze ends.

That date is the earliest possible retirement and should not be read as a scheduled shutdown day. The contractor can leave the bot untouched all winter and use the off-season to consider migrating to Claude Sonnet 5.6, the current Sonnet model.